Projects written in C#, Go or Rust each add the Anthropic SDK through their own toolchain before using Claude Managed Agents (beta). One line covers C#: `dotnet add package Anthropic`. One line also covers Go: `go get github.com/anthropics/anthropic-sdk-go/v2`. Rust is the case with two steps, since `cargo add anthropic` is followed by `cargo add tokio --features macros,rt-multi-thread`, which enables the `macros` and `rt-multi-thread` features of `tokio`.